**Q: Who needs to be in the room when we plan a Claude Code deployment?**

Representatives from engineering, information security and governance. Anthropic reported in its May 14, 2026 article "How Claude Code works in large codebases" that it had observed the smoothest deployments at organizations that establish cross-functional working groups early. These groups bring the three functions together for two jobs: defining requirements jointly and building a rollout roadmap. Timing is part of the finding, since the organizations in question formed the group early. The claim comes from Anthropic's own observation of Claude Code deployments.